**What a skill-serving MCP server commits to**

Whatever an MCP server declares for skills, it has to deliver. The skills must be valid Agent Skills, each declared method must be implemented, and base support for the Resources primitive is part of that obligation. Directory listing cannot be offered for only some folders: once a server opts in, all directories in its served skill namespaces have to be supported. The opt-in is the `directoryRead` setting of the `io.modelcontextprotocol/skills` extension, which defaults to `false` and triggers the requirement when set to `true`.